**Q: A tutorial told me base64 is the only way to send a PDF or picture to Claude's Messages API. True?**

That has not been true since February 27, 2025. On that date, Anthropic added URL source blocks for images and PDFs to the Messages API. A URL source block lets you reference the image or PDF directly through a URL, so you no longer have to base64-encode the file for the request.

The change covered both file kinds you mentioned: images, documented under Vision, and PDFs, documented under PDF support. If your product photo or report already has a URL, a URL source block is the way to point Claude at it. The tutorial describes how things worked before that release.